# A Hand-Off Letter: What an Owner Still Has to Settle on `anthropic` Python SDK 1.x

Moving from 0.x to 1.x of the `anthropic` Python SDK involves mechanical edits that anyone can make and choices that belong to the project owner. This letter shows how an engineer can return those choices without making them silently.

> The renames are finished. These items need your answer.
>
> **Model.** The nightly summary job called `completions.create` with `HUMAN_PROMPT` and `AI_PROMPT`, all of which break on 1.x. I ported it to the Messages API. Please confirm the model for that call.
>
> **Sampling.** I removed `temperature`, `top_p` and `top_k` from our SDK calls. A call may keep one through `extra_body` only when three things hold together: the upgraded code still sends API version `2023-06-01`, the call pins an older model, and it visibly depends on the setting. Tell me if any call qualifies.
>
> **Bedrock.** Two `AnthropicBedrock()` constructions have no `aws_region=`, and I found no region in the deployment files. Version 0.x warned and used `us-east-1`; 1.x raises `ValueError`. I did not guess. Please supply the real region through `aws_region=` or `AWS_REGION`. Our usage logger also read `amazon-bedrock-invocationMetrics` frames from streams, and 1.x no longer yields them.
>
> **Remaining choices.** The Python 3.10 floor and CI matrix are proposed as a separate hunk. I edited imports to `httpx2`, the SDK's new HTTP library, and `httpx2.alias_httpx()` is the alternative if you prefer it. One header was spelled in two casings, so please check the value I combined.

A letter like this should also list whatever could not be verified, such as tests that were not runnable, along with the exact commands that finish the job.